Aiko, a product manager, has rewritten the instructions for her team's research bot and wants the change to take effect without ending up with two bots. She uses the Chat SDK × Claude Managed Agents quickstart and made her edits in `setup/agent-config.ts`. The command she needs is:

```bash
npm run update-agent
```

It pushes the new name, model and system prompt onto the existing agent as a new version, through `agents.update`. Sessions that are already running keep their pinned version, and new chats use the latest one, so Aiko should open a new chat to see her rewrite in action.

She should never re-run `npm run setup` for this purpose, because that would create a duplicate agent instead of updating the one she has.